Mass, volume and bounding box, along with the parameter values used and any other model-computed property, are captured per variant so that a batch of CAD designs can be handed off for a trade study. The handoff format is a manifest shaped for `trade-study-report`, a skill in the Claude for Manufacturing plugin. Capturing the properties and building that manifest are tasks of design-space-explore, the plugin's variant generation skill for Autodesk Fusion.